The message "Last check couldn't start" means that the setup of a self-hosted Claude Managed Agents server stopped a risk detection check, for example because `inference.provider` is `gateway`. If an earlier check completed, the page shows **Failed** instead, and that label's tooltip can say that the server's setup stopped the check. Either way, look in the server log for the reason.